An IT administrator at a university has inherited an Anthropic organization from a colleague who moved to another department. He finds a federation rule and wants to know which workspaces are attached to it before he changes anything.

List Federation Rule Workspaces, an endpoint of the Claude API, answers that question. It is a GET request whose path takes the ID of the rule he is inspecting:

```
GET /v1/organizations/federation_rules/{federation_rule_id}/workspaces
```

His colleague left behind an Admin API key, but that key is no help here, because this endpoint does not accept Admin API keys. The call requires an OAuth access token carrying the `org:admin` scope. He can obtain one by running `ant auth login --scope org:admin`, or one can come from a workload identity federation rule.